`review-responses/<case_id>.json` is the Amazon S3 path to verify when a Safety Case (Anthropic's investigation request in Enterprise Frontier Safeguards, beta) stays `open`. Google Cloud Storage uses `<organization ID>/review-responses/<case_id>.json`. The `rvc_` ID in the name must match the `case_id` field, so this content belongs in `rvc_01Hq3Zt8KpWv5NcR2yLbXs7D.json`:

```json
{
  "schema_version": 1,
  "case_id": "rvc_01Hq3Zt8KpWv5NcR2yLbXs7D",
  "submitted_at": "2026-11-25T16:02:10Z",
  "determination": "no_violation"
}
```

Also confirm that the file is plain JSON, at most 256 kB, with no byte order mark. Further validity rules apply as well.